**What kinds of organization analytics can I pull with the Anthropic Rust SDK, and can I fetch a single record by ID?**

`client.organization().analytics()` branches into seven sub-resources: `summaries()`, `users()`, `apps().chat().projects()`, `connectors()`, `plugins()`, `skills()` and `artifacts()`. None of them has a `retrieve` method for fetching one record. Each offers only `list`, which sends a `GET` request to a path under `/v1/organizations/analytics/` and returns a `Page` of results when awaited.

The item type inside the `Page` depends on the sub-resource. For example, `users()` yields `Page<AnalyticsUserActivity>`:

```rust
// params: UserListParams
// GET /v1/organizations/analytics/users
client.organization().analytics().users().list(params).await
```

These seven Rust resources also have no methods to create, update or delete anything.